**Why tasks left the MCP core protocol**

When tasks first appeared as an experimental feature in the `2025-11-25` release of the Model Context Protocol, no extension mechanism was available yet, so the feature was a stopgap placed in the core. Once MCP extensions were formalized, that version could be taken out of the core and relocated to an official extension. The proposal that makes this move is SEP-2663, Tasks Extension, created on 2026-04-27. It does not reflect protocol changes made after it was finalized.